Wanting to stop staff from giving Claude shell access to company servers, an Owner on an Enterprise plan turned off **Computer access**. Members are still connecting over SSH from the Claude desktop app.

Switching off **Computer access**, whether for the whole organization or for a role, isn't enough to block SSH in the desktop app. For chats and Cowork tasks, the right control is **SSH in chats** in **Organization settings > Capabilities**, if the organization has it. Once Claude Science is set up, the same setting can also be turned off in **Organization settings > Claude Science**, where it is named **SSH**. Desktop app versions older than 18.57950.2 don't apply the **SSH** setting.

Claude Code's desktop sessions are handled separately. To block SSH there as well, she turns SSH sessions off in managed settings.